**Writing an inventory script for Anthropic-managed usage**

*I want to scan dozens of repos and projects and flag those on Claude Models on Google Cloud (Anthropic managed). Which strings should my script match?*

Three kinds of evidence identify Claude Models on Google Cloud (Anthropic managed), the Anthropic-operated Claude API reached through a Google Cloud project:

1. **Client names in code:** match `GoogleCloud`, as in `AnthropicGoogleCloud`. Go spells it in lowercase, `googlecloud`, so a case-sensitive pattern needs both forms.
2. **Request host:** match `claude.googleapis.com`.
3. **IAM roles:** match `roles/claude.admin`, `roles/claude.user` and `roles/claude.viewer`.

Hits on `Vertex` (`vertex` in Go) or on a host containing `aiplatform` go in a separate bucket, because those indicate Claude on Vertex AI, which Google operates.